The earnings-analysis skill in Anthropic's earnings-reviewer plugin requires four charts beyond its quarterly trend charts. Revenue by segment/geography is a stacked bar or table of the current quarter versus YoY (year over year), with growth rates. The beat/miss summary is a waterfall or table of what drove variance from estimates. The estimate revision chart uses bars to compare old and new FY estimates. The valuation chart, on P/E or EV/EBITDA, shows the historical range, current multiple and fair value multiple. If space allows, optional charts cover peer comparison (if peers have reported), guidance versus Street, cash flow metrics and notable balance sheet highlights.